Intuit Accountant Suite is a plugin listed in the Claude marketplace. According to its listing, it brings a user's client books and firm permissions into Claude. Two things therefore come across together: the accounting records kept for clients, and the permissions the firm has set for that user. The marketplace page for the plugin sits at https://claude.com/marketplace/plugins/intuit-accountant-suite.